`active-share-change` is the event a Zoom Video SDK for Web app listens for to receive a screen share. If `payload.state` is 'Active', the handler pauses briefly so the DOM element exists (100 ms in the Zoom plugin's example) and then calls `stream.startShareView()` with the element and `payload.userId`. If the state is 'Inactive', it calls `stream.stopShareView()`. The code shows the canvas case:

```javascript
client.on('active-share-change', async (payload) => {
  const stream = client.getMediaStream();
  if (payload.state === 'Active') {
    await new Promise(resolve => setTimeout(resolve, 100));
    const canvas = document.getElementById('share-canvas');
    await stream.startShareView(canvas, payload.userId);
  } else if (payload.state === 'Inactive') {
    await stream.stopShareView();
  }
});
```